**Q: I assumed the location of model inference in Claude Managed Agents followed from my environment settings. Is that where I pin it?**

It is pinned on the agent. The field is `model.inference_geo`, part of the agent's model configuration in Claude Managed Agents (beta), and it fixes where model inference runs. It is the platform's control for data residency. An environment concerns something else, namely the place where the agent's tools execute.

Two details matter when you use it. A per-session override exists, so an individual session can depart from the value on the agent without a separate agent being created. Roster uniformity also applies, which you need to account for when the agent works with a roster of other agents.